Server-side context management never invalidates thinking blocks on Claude models with preserved thinking. Context editing, the Claude API beta (header `context-management-2025-06-27`) that clears tool results or earlier thinking before the prompt reaches Claude, is applied server-side and falls under that guarantee. Client-side edits have no such assurance. When an application alters an earlier turn itself, the thinking blocks in every later assistant turn can be invalidated.